**A certificate fingerprint that looks unnecessary**

A DevOps contractor tidying a client's script notices a step that fetches a fingerprint of Microsoft's login certificate. She wonders whether she can delete it.

She can't. According to the setup guide of Anthropic's claude-for-msft-365-install plugin, which connects the Claude Office add-in to AWS Bedrock, `aws iam create-open-id-connect-provider` requires a thumbprint. AWS validates major identity providers through its own trust store, but the parameter can't be omitted. The guide gets the SHA-1 fingerprint of the certificate for `login.microsoftonline.com` by piping `openssl s_client` into `openssl x509 -fingerprint -sha1`, then stripping the label and colons:

```bash
THUMBPRINT=$(openssl s_client -servername login.microsoftonline.com \
  -connect login.microsoftonline.com:443 </dev/null 2>/dev/null \
 | openssl x509 -fingerprint -sha1 -noout | cut -d= -f2 | tr -d ':')

aws iam create-open-id-connect-provider \
  --url "https://${ISSUER}" \
  --client-id-list "${CLAUDE_APP_ID}" \
  --thumbprint-list "${THUMBPRINT}"
```

`ISSUER` is `login.microsoftonline.com/${TENANT_ID}/v2.0`, and `CLAUDE_APP_ID` is the client ID of the app that the add-in signs in as.